**Q: My hookify regex isn't matching. A colleague says to leave the pattern unquoted in the YAML. Is that good advice?**

Yes, it agrees with the README of hookify, Anthropic's plugin for building hooks from markdown rule files, which advises unquoted patterns in YAML to avoid escaping issues. An unquoted pattern line looks like `pattern: rm\s+-rf`.

The README gives two more steps for a pattern that does not match. One is to test the regex on its own with Python, substituting your own pattern and sample text:

```bash
python3 -c "import re; print(re.search(r'pattern', 'text'))"
```

The other is to start simple and then add complexity. Hookify patterns use Python regex syntax.